`auto-disabled after sustained delivery failures` is the `disabled_reason` given to a Claude Managed Agents (beta) webhook endpoint whose deliveries have failed continuously for a sustained period. What triggers it is the length of time the endpoint has failed without interruption; the number of deliveries isn't counted. One `2xx` response resets the window, so a single event that fails intermittently can't disable the endpoint.